**Choosing between `query()` and `ClaudeSDKClient` in the Python Claude Agent SDK**

The Claude Agent SDK offers two ways to send research questions to an agent, and the choice turns on one issue: does a later question depend on an earlier answer?

`query()` is stateless and single-turn. Every call stands alone, keeps no conversation memory and receives no context from the calls before it. `ClaudeSDKClient`, imported with `from claude_agent_sdk import ClaudeSDKClient`, carries the conversation history from one query to the next.

Pick `query()` in these situations:

- The task is a one-off research question in which context doesn't matter.
- Several independent research tasks are to be processed in parallel.
- Each question should begin with fresh context.

Avoid `query()`, and use `ClaudeSDKClient` for its conversation history, in these situations:

- An investigation spans several turns and builds on previous findings.
- Initial results will be refined iteratively.
- The analysis is complex enough to require sustained context.

A pair of questions shows the dividing line. Someone asks "What are the top AI startups?" and follows with "How are they funded?" Sent as two `query()` calls, the second question arrives with nothing to say which startups are meant. Sent through one `ClaudeSDKClient`, the first exchange is part of the history when the second question is asked.

Requests shaped like "find X, then analyze Y based on what you found", when split across several queries, belong to the client. A list of unrelated topics that each need a quick summary belongs to `query()`.